A tool such as `get_repos`, used to give Claude access to GitHub, is made of two parts: a schema and a function. With Model Context Protocol (MCP), both parts live in the MCP Server, the specialized interface to the outside service, rather than in the developer's own server. The developer's server connects to the MCP Server to make use of the tool.